**We build on the Claude Console and I'd like to pull details about a plugin marketplace from a script. Can my organization call that endpoint?**

No. The Plugins API, which includes the Get Plugin Marketplace endpoint (`GET /v1/organizations/plugin_marketplaces/{marketplace_id}`), is limited to Claude Enterprise organizations, and Claude Platform (Claude Console) organizations don't have access to it. A second exclusion applies as well: the Plugins API is unavailable to any organization that has HIPAA readiness enabled. To retrieve a marketplace by its ID with this endpoint, your organization therefore has to be a Claude Enterprise organization without HIPAA readiness enabled.